**Q: We call Claude through Microsoft Foundry and Amazon Bedrock rather than directly. I assumed OpenTelemetry tracing only works on Anthropic's own API endpoint. Is that right?**

No. OpenTelemetry support is stable on all of these platforms:

- Claude API
- Amazon Bedrock, including Amazon Bedrock (bedrock-runtime)
- Claude Platform on AWS
- Claude Models on Google Cloud, both Anthropic managed and Google managed
- Microsoft Foundry

Spans, the OpenTelemetry records of individual steps in a trace, come from two emitters. The Anthropic SDK emits SDK spans, and the Claude API emits API spans. Each emitter has its own setup: one for OpenTelemetry with the Anthropic SDK and one for OpenTelemetry with the Claude API.